**Q: I assume the initiating-coverage skill has Claude write up valuation first and work backward. Is that the order?**

It is the reverse: valuation comes last among the quantitative sections, the parts of the report that interpret the financial model. Step 3 of Task 5 (Report Assembly) of the initiating-coverage skill, in Anthropic's anthropics/financial-services repository, sets this writing order:

1. Financial Analysis (1,200-1,800 words)
2. Projection Assumptions (2,000-3,000 words)
3. Scenario Analysis (1,500-2,000 words)
4. Growth Drivers (800-1,200 words)
5. Valuation Methodology (800-1,200 words)

Projection Assumptions has the largest word range, and both it and Scenario Analysis are marked critical.